Claude in Chrome conversations that ran as remote sessions or as chats carry no field identifying them as coming from the browser extension. A Compliance API export for a Claude Enterprise organization must therefore retrieve every session with `product_surface` `cowork_remote` and every chat. Keep both records even when they seem to overlap: a chat can continue in a remote session, and either one may contain content absent from the other.